Hana is building an internal tool for a property management office. The embedded phone shows up on the page, and she has a settings object ready, but she doesn't know how to hand those settings to the phone.

In the Smart Embed postMessage bridge example from the partner-built Zoom plugin's phone skill (anthropics/knowledge-work-plugins repository), the host page initializes Zoom Phone Smart Embed by posting a message of type `zp-init-config` to the phone iframe, with the configuration in `data`:

```javascript
const ZOOM_ORIGIN = 'https://applications.zoom.us';
const iframe = document.querySelector('#zoom-embeddable-phone-iframe');

function initSmartEmbed(config) {
  iframe?.contentWindow?.postMessage({
    type: 'zp-init-config',
    data: config,
  }, ZOOM_ORIGIN);
}
```

Smart Embed is controlled through `window.postMessage`, so initialization is a message like the other commands. Timing matters for Hana: the example says reliability depends on strict initialization order and advises calling APIs only after the iframe readiness callback.